**Q: I'm writing tickets for our Claude Sonnet 5.6 migration. How should I split up the work on conversation history?**

The goal is append-only conversations. When a thinking block is sent back after the system prompt, tools or an earlier message changed, Claude Sonnet 5.6 requests return a 400 error by default. The work divides into four tickets:

1. Check your code for edits to earlier content. If a product such as the Claude Agent SDK manages your history, you might have nothing to change.
2. Replace each edit. Instructions or tools, for example, can be changed without an edit.
3. Pin the tool list of any MCP server whose list can change.
4. Test on Claude Sonnet 5.6, outside a batch, since a failing batch item returns no error by default.

Finish all four before switching models.